**Q: What value do I pass as `page` to get the second batch of workspaces for a federation rule?**

There is no second batch to fetch. On the Claude API's List Federation Rule Workspaces endpoint, `GET /v1/organizations/federation_rules/{federation_rule_id}/workspaces`, `page` is an optional string query parameter, described as an opaque cursor taken from a previous response's `next_page`. The endpoint accepts it but it has no effect, and `next_page` is always `null` here, so you never receive a cursor to pass back. Every workspace enablement arrives in the first response, so leave `page` out. The request needs an OAuth access token with the `org:admin` scope; Admin API keys are not accepted.